Site Ranking, a service of the Medidata connector in Claude, lets users request the top n predicted high-performing clinical trial sites. A request can use core criteria, meaning phase and indication, or more granular study criteria such as age, eligibility, and number of study arms. Users can also ask which sites rank in the top 25% for predicted performance on their specified criteria. Access is limited to subscribed customers of Medidata's Intelligent Trials/Study Feasibility application, and subscription access must match the queries.